A path prefix on a Claude Tag Bundle credential, set in `path_prefixes`, matches every path that begins with its text. `/v1/data` therefore includes `/v1/data-2`. `/v1/data/` covers paths beneath it and leaves out `/v1/data`. The Claude Tag API (beta, Claude Enterprise organizations only) refuses `/` by itself and any prefix lacking a leading `/`. Prefixes are no substitute for the service's own permissions, so restrict the secret at the service as well.